Two product families come from Voyage AI by MongoDB, an embeddings provider you can use with Claude since Anthropic offers no embedding model: embedding models and rerankers. The embedding side includes general-purpose, multimodal, contextualized, and domain-specific models, and not all of them share one entry point. A multimodal model such as `voyage-multimodal-3.5` needs `multimodal_embed()`. A contextualized chunk model such as `voyage-context-4` needs `contextualized_embed()`. A reranker such as `rerank-3` needs `rerank()`. Only a text embedding model such as `voyage-4` goes through `embed()`.